Count depth, also called total counts, is the total number of UMI/reads recorded for each cell in single-cell RNA-seq data. The scverse quality control guidelines in the single-cell-rna-qc skill of Anthropic's bio-research plugin give a typical range of 500-50,000 counts per cell, noting that it varies by protocol. The metric matters because cells with low counts may be empty droplets, debris or poorly captured cells. A bimodal distribution of count depth is listed as a red flag, since it may indicate a mix of high- and low-quality cells.